**Q: I ran `/clear` in a subagent's view in Claude Code, pressed Down then Enter, and it answered No. Why?**

The order of the choices changed. Claude Code 2.1.331 (November 23, 2026) rearranged several confirmation questions to list Yes first: the one for stopping auto-connect in `/ide`, and the ones for `/clear`, `/compact` or `/rewind` in a subagent's view.

The starting selection stayed the same, and these questions still open on No. With Yes listed first and the selection beginning on No, pressing Down then Enter answers No. To confirm the command, make sure that Yes is the selected choice before you press Enter.